**Q: My understanding is that Claude's Model Builder plugin can benchmark a public company against its peers on valuation multiples. Have I got that right?**

You have. The skill for this is `comps-analysis`, where "comps" refers to comparable company analysis. According to the Model Builder listing in the Claude marketplace, the skill builds "institutional-grade comparable company analyses". That description is the listing's own wording. Each analysis includes operating metrics, valuation multiples and statistical benchmarking, and the output is in Excel/spreadsheet format. Public company valuation appears among the uses that the listing gives for `comps-analysis`.